Requesting a geography and confirming it are two steps in one Python call to Claude Opus 5.6 on the Messages API. The request asks for US-based infrastructure; the response's usage data, the same object that holds `input_tokens` and `output_tokens`, reports the geography that served it. With the Anthropic Python SDK, both steps use the name `inference_geo`.

```python
import anthropic

client = anthropic.Anthropic()

response = client.messages.create(
    model="claude-opus-5-6",
    max_tokens=1024,
    inference_geo="us",
    messages=[{"role": "user", "content": "Write a two-line poem about rain."}],
)

for block in response.content:
    if block.type == "text":
        print(block.text)
print(f"Inference geo: {response.usage.inference_geo}")
```